**No beta namespace, no automatic refusal retry**

PHP code that reaches Claude through the Microsoft Foundry client or the Amazon Bedrock (`bedrock-mantle`) client needs its own logic for retrying a refusal. Those two clients lack a beta namespace, and the automatic retry depends on one: it covers only Create a Message calls, streamed or not, that are sent through the beta namespace, and it leaves all other calls unmodified. That automatic retry is the Claude SDKs' client-side refusal fallback middleware, a beta feature.